Jordan Weir, Senior Engineer at the legal AI company Spellbook, gave his view of Anthropic's standing in Anthropic's case study about Spellbook. "There have been many times in the last three years that Anthropic was substantially ahead of anything anyone else was doing," he said. Weir added that this was why he "pushed a lot of features into the Anthropic bucket."